**`AsAny()` and `RunToCompletion` in Go tool use**

`RunToCompletion` drives the Anthropic Go SDK's beta tool runner until it ends. Its argument is a `context.Context`, and it returns the final message plus an error that must be checked. `block.AsAny()` then lets a type assertion to `anthropic.BetaTextBlock` isolate the text blocks.

```go
ctx := context.Background()
finalMessage, err := runner.RunToCompletion(ctx)
if err != nil {
	log.Fatal(err)
}
for _, block := range finalMessage.Content {
	if textBlock, ok := block.AsAny().(anthropic.BetaTextBlock); ok {
		fmt.Println(textBlock.Text)
	}
}
```